People signing up with Claude from your connector (a Beta Service) need a chance to see who is asking for their account, because the OAuth client might not be Claude. The `idp_hint=claude` parameter can't settle that question, as anybody can type it into a URL. Show them the client's name and the host of its `redirect_uri`, plus their account's email address so that a wrong login stands out. The page that carries these three details is the permission screen, and your authorization server never skips it.